**What's the downside of requiring customer tokens for all billing?**

*Turning off operator-only authentication in Linked billing sounds like a pure win. What do I risk?*

You give up the ability of your operator service account to bill linked customers without their tokens, so token refreshes become essential to every customer's requests.

For a single customer, losing the refresh token means you can't bill them until they link again. For all customers, anything that halts refreshes causes requests to fail as each access token expires, and those tokens last at most 1 hour. Two changes that halt refreshes are switching off **Offline access** for your app and clearing its default workspace. Claude Platform OAuth is in beta.